The browser's developer console is the main debugging tool for a website embedded in an MCP App in Claude. An embedded site is a website that the app loads in an `<iframe>` inside its view, and a view is one rendered instance of the app's UI. When the view opens but the site is missing, the developer opens the console on the Claude page and matches the message there to its cause. In a Claude app, the console is opened from the developer tools.